**One shared formatter for `amount` on both spend limit endpoints: safe?**

*Claude Enterprise. I render rows from the effective list and from lookups by ID.*

Not for `null`, because the Spend Limits API gives it two meanings. On a member's effective row, from `GET /v1/organizations/spend_limits/effective`, `null` means unlimited. On a configured row, from `GET /v1/organizations/spend_limits/{id}`, `null` says only that no numeric spend limit is set.

A configured row therefore can't tell you whether the member is uncapped or held to included usage. The effective row can: `null` is unlimited, and `"0"` means the member cannot use Claude beyond their plan's included usage. Print "unlimited" only for effective rows, and something like "no amount set" for configured ones.